**Q: We use the Enterprise Admin Console with Claude Desktop on 3P. Can settings there change which hooks run, or is that only decided on the device?**

The console can affect them. In Claude Desktop 19.56994.0 or later, the Enterprise Admin Console's Claude Code settings can do two things to local Code sessions: add hooks to them, or turn off your organization's plugins' hooks in them. Hooks are what run at set points in a session, for example to log a prompt or block a tool call. If a plugin's hook isn't running in local Code sessions on that version or later, the console's Claude Code settings are one place to check.